`ToolUnion` wraps the memory tool when it is added to the `Tools` list of a Claude API request in the Anthropic C# SDK. The wrapped object is a new `MemoryTool20250818`, constructed with no arguments:

```csharp
Tools = [new ToolUnion(new MemoryTool20250818())]
```

Because the memory tool is non-beta, this line goes with types from `Anthropic.Models.Messages` and a call on `client.Messages.*`.